Two kinds of machine are invisible in the usage numbers: those that never open a session with the plugin enabled, and those whose shell cannot launch the telemetry hooks, Windows without Git Bash being the example given. Because of these gaps, reported failure rates are a lower bound rather than the full count, and should be compared with install counts and Claude Code's hook-failure events. That caution comes from the README of Code Modernization, a Claude Code plugin.